**Graded work in Claude Managed Agents: how an outcome runs**

Some jobs given to an agent end in one thing that can be inspected: an artifact, a report, a pull request. Claude Managed Agents has a kickoff event for such jobs, `user.define_outcome`, and it is the default choice for them in place of `user.message`. A session starts with one of these two events, never with both.

An outcome pairs a task with a rubric, which is the developer's written standard for finished work. The Managed Agents harness grades each iteration of the agent's work against the rubric, and the agent revises until the work passes. The optional `max_iterations` field bounds the number of rounds. It is 3 when omitted and cannot exceed 20.

In the Python SDK, which exposes Managed Agents under `client.beta`, the event is a dict with a `description`, a `rubric` and, if wanted, `max_iterations`:

```python
outcome = {
    "type": "user.define_outcome",
    "description": "Write a competitor-pricing report as report.md",
    "rubric": {"type": "text", "content": STARTER_RUBRIC},
    "max_iterations": 5,
}
```

The name `STARTER_RUBRIC` refers to a plain string. Markdown works well, and the text is a starting point whose criteria are meant to be tuned:

```python
STARTER_RUBRIC = """# Report rubric - starter, tune the criteria
- Output is a single `report.md` in /mnt/session/outputs/
- Every claim cites a source URL
- Includes a summary table with one row per competitor
- Prices are current as of the run date and each row says where it was read from
- No placeholder text, TODOs, or empty sections remain
"""
```

These five criteria fix the file and its location, demand citations, shape the table, date and attribute the prices, and forbid unfinished text.